An upgrade rollback in self-hosted Claude Managed Agents starts the old release from its old values files or Compose directory. After a change or leak of the agent identity signing key, those may hold or name an earlier key. If so, first replace it with the key in use and its files. In that case, also match `published_key_files` to the settings in use, because the old list can return a leaked key to your key set.